**Adapting an installed plugin to how you work**

A Claude plugin's skills and connectors may not match your workflow as installed, and Claude can help change them. The adjustment takes place in a new Claude Cowork task, which opens already holding a prompt about the plugin and starts once you click "Let's go." To create that task, view the installed plugin in Cowork and click "Customize" at the upper right.